The `Host` header on requests that a Claude Enterprise MCP tunnel proxy sends to an MCP server holds the host and port of the route's internal URL. For a route that points to host `docs-mcp.example.corp` on port 8080, the value is `docs-mcp.example.corp:8080`. When the server refuses that header, it returns status 421, and the proxy logs `request completed` with that status. Adding the same host and port to the server's allowed hosts resolves the error.